**Q: How does the fraud review agent in the Claude Cookbook find past cases like the one it's reviewing? Does it embed a new query each time?**

No new embedding is made. This Claude Managed Agents example uses the custom tool `hybrid_search_similar_frauds`, which takes a required `transaction_id` and an optional `k`, the number of precedents (default 5). The host-side Python handler loads that transaction from MongoDB Atlas and uses its stored `embedding` as the query vector and its `text` as the keyword query. It runs a `$rankFusion` pipeline, which fuses vector and full-text rankings server-side and needs MongoDB 8.0 or later. Results are filtered to `DECIDED_STATUSES`, so already-decided cases serve as precedent, and the transaction under review is removed from the list.